**Do I define `navigate`, `left_click` and `screenshot` as separate tools?**

*I started writing a JSON schema for each browser action and it's getting long.*

You can stop writing them. The Claude API's browser use tool is a toolset, so one entry in `tools` brings in its member tools:

```json
{"type": "browser_toolset_20260801"}
```

That entry takes no `name`, and the request needs no beta header. Claude can then call members including `navigate`, `read_page`, `left_click`, `type` and `screenshot` against the browser your application runs. Four members are not part of the default set: `javascript_exec`, `file_upload`, `read_console` and `read_network` stay off until you enable them. The tool works on Claude Opus 4.8 and later, Sonnet 5 and later, Haiku 5.5, and Fable and Mythos models, and is unavailable in Managed Agents.